**Moving EFS storage to Google Cloud Storage, or changing it on AWS**

Anthropic caps how many buckets you can have for customer-owned storage under the Enterprise Frontier Safeguards (EFS) beta. Because of that limit, leaving Amazon S3 for Google Cloud Storage begins with talking to your Anthropic account team. Organizations on Claude Platform on AWS have a broader condition: whatever replacement bucket they have in mind, they should check with the account team ahead of making the change.